When Claude's actions appear as `Blocked` in Auto mode in Claude Desktop on an LLM gateway, and the turn perhaps halts on the card `Auto mode’s safety check was unavailable`, one cause is an unreadable `safeguard_results` field. Actions requiring review are not run in that case, and tasks add a notice starting `Auto mode is unavailable`. An administrator can hand the review to Claude Code's built-in safety check by setting `inferenceGatewayAutoModeServerChecks` to `false`, which turns **Server-side Auto mode checks** off. That workaround is temporary, because the built-in check ends on February 16, 2027.